**Q: MCP server matches both my allowlist and my denylist in Claude Code. Which wins?**

The denylist wins. Claude Code checks `deniedMcpServers` before it looks at `allowedMcpServers`, and a server that matches a deny entry stays blocked even when it also appears on the allowlist.

A `deniedMcpServers` entry blocks a server when it comes from one of three places: managed settings, user settings, or the `--settings` flag. That means a user can block a server for themselves even though an administrator's allowlist covers it. In-process `type: "sdk"` servers registered by the app that started the session are an exception, because they skip the denylist check along with the other policy checks.